Two people want Wei's chart in two forms. Her department head needs it on a slide, and her co-authors want to click around in it themselves. Wei, a lecturer, had Claude build a clickable correlation matrix from her survey CSV in the Claude app, and she was about to take a screenshot for both requests.

Hovering over the inline visual that Claude created shows the options she needs. One copies the visual as an image, which suits slides. The other is Save as Artifact, the choice when she wants something interactive to share with collaborators.

Wei copies the image into the department head's deck and uses Save as Artifact for her co-authors. If she also needs prose for her report, she can ask Claude to write the paragraph from what the chart showed.